An engineer at a video-streaming company rewrote the prompt for an internal code reviewer after moving it to Claude Sonnet 5. He tried the new version on two pull requests, liked the longer output, and is ready to ship it to every repository.

Two examples do not show whether the reviewer improved. When tuning code-review prompts for Claude Sonnet 5, iterate against a subset of your evals or test cases and confirm that recall or F1 score went up. Recall is the share of known bugs that the reviewer reports, and F1 combines recall with precision, the share of reports that are correct. Measurement matters here because a harness tuned for an earlier model might show higher precision but lower recall on Claude Sonnet 5. He should pick part of the team's labeled test set, run each prompt version on it, and compare the scores.